One corrected typo was the whole deploy. A bike-rental support bot had a misspelled word in the description of one tool, the developer fixed it, and the next requests to the Claude API found nothing reusable in the cache, not even the system prompt or the chat history, which nobody had touched.

Prompt caching, which lets the API reuse the already-processed beginning of a request, works on a prefix with a fixed order: `tools` → `system` → `messages`. When one level changes, that level and every level behind it are invalidated. Tool definitions come first, so modifying any of them, even by a single word, invalidates the tools, system and messages caches together.

The developer can keep tool definitions identical from request to request and expect each edit to them to discard the entire cache.